Claude for Microsoft 365 is Anthropic's product that places Claude inside four Microsoft applications: Excel, PowerPoint, Word, and Outlook. It works as one conversation across those apps, so context carries from Outlook to Word to Excel to PowerPoint. According to Anthropic, when a user changes one thing, every open file catches up. Anthropic summarizes the idea as starting in the inbox and ending in the deck, with Claude remembering everything in between.